An approval from a `PreToolUse` hook does not settle a tool call if the tool's own permission check afterwards ends in an error. Version 0.3.323 of the Claude Agent SDK for TypeScript changed how this situation resolves, with two possible outcomes. An app without a permission callback sees the call refused. An app that has one receives the call there, in `canUseTool`.